Cache-aware ITPM limits, under which prompt cache read tokens no longer counted against the Input Tokens Per Minute limit for Claude 3.7 Sonnet on the Anthropic API, were described by Anthropic in March 2025 as making that model particularly powerful for applications that need extensive context and high throughput together. Anthropic gave three examples: document analysis platforms that must keep large knowledge bases in context, coding assistants that reference extensive codebases, and customer support systems that draw on detailed product documentation.